**Before I script folder creation for my `/claude-api build-eval` runs: can I append a date or a model name to each variant folder?**

No. A variant is one version of your app under evaluation, and the report builder accepts two naming forms for its directory: exactly `baseline`, or `v<N>`, meaning the letter `v` followed by a number, as in `v1` and `v2`. Anything else is ignored. Names such as `v1-better-prompt` and `variant_a` both fail the match, and so would a suffix carrying a date or a model name.

You get no error when this happens, so the run is simply absent from the report. Have your script emit the strict names, and put the human-readable name in the first line of the variant's `change.md`.